**Where does the user go in the role-update call: body or URL?**

Changing a member's role with the Claude API. Do I pass their email in the JSON?

**Answer:** The member goes in the URL, and the value is their ID. The Update User endpoint identifies who to change through the `user_id` path parameter, a string that holds the ID of the User. It fills the last segment of `/v1/organizations/users/{user_id}`. An ID looks like `user_01WxYzAbCdEfGhJkMnPqRsTu`, so a request for that member is sent as:

```
POST /v1/organizations/users/user_01WxYzAbCdEfGhJkMnPqRsTu
```

The JSON body carries the `role` parameter, which is the new organization role for that member.